**Script calls fail with no event, yet a message leaves scripts open**

New calls can fail without any event while scripts are still open in Claude Managed Agents with async tools (beta header `managed-agents-2026-04-01`). When you then send a message to the primary thread, the scripts aren't ended by it, and the agent doesn't have to wait for them to finish before reading it. Calls stay blocked until the agent produces a non-refusal response. The stop with this behavior is a refusal.